**Adding extension support to an MCP client**

Adding extension support to a Model Context Protocol (MCP) client follows four steps:

1. Review the extension's specification.
2. Declare support in the `extensions` field of the client's capabilities, and read the server's `extensions` from its `server/discover` response.
3. Implement the protocol requirements of the extension.
4. Submit a pull request to update the MCP Extension Support Matrix, the community-maintained table of which clients implement which official extensions.

Extensions are opt-in, so one is used only when client and server both declare it.